Some Zoom Team Chat integrations need three things at once: slash commands, cards and bot responses. A developer in that position can study a sample that displays the chat lifecycle from end to end, while accepting more moving parts than a simple receiver would have. The partner-built Zoom plugin, part of Anthropic's knowledge-work-plugins GitHub repository, names this shape the full chatbot sample in its Team Chat sample comparison.